An agent whose live requests force a tool call cannot reuse that instruction when it warms the Claude API prompt cache at boot. The warm-up asks for zero output tokens through `max_tokens: 0`: the API runs prefill, stores the prefix up to the `cache_control` breakpoint and never answers the placeholder user message. Forcing tool use on that request is rejected with `invalid_request_error`, and the rejection covers both forcing forms. The parameter to check is `tool_choice`, which must be neither `{"type":"tool"}` nor `{"type":"any"}` in the pre-warm.